**Q: Need a long list of possible acquirers. Can the Grasp plugin build one, or only import what I have?**

It covers both. The `creating-tables` skill of the Grasp plugin for Claude is used when someone wants to find, build, generate, source, map or import a long list, which the plugin also calls a source universe. Acquirers are one of the named types. The others are companies, targets, peers, competitors, buyers, investors and M&A/deal transactions, so a list can be made of deals as well as of organizations. Narrowing such a list is a separate task: the plugin's `screening-and-shortlisting` skill is the one that turns Grasp tables or universes into qualified, prioritized, ranked or top-N outputs.